Noor has half-written a proposal to change how Model Context Protocol (MCP) clients obtain permissions, along with a small working demo. She wants criticism early, and she wants the eventual decision-makers to see what reviewers thought.

The MCP Authorization Interest Group offers SEP and draft feedback. Authorization-related SEPs (proposals in MCP's SEP process), ext-auth extension drafts, reference implementations, and demos are presented on the group's call and in `#auth-ig` Discord threads, both before and during the SEP process. The group's rough consensus is recorded in meeting notes for sponsors and Core Maintainers to draw on. Noor can also find input for her draft: problem statements, use-case catalogues, and recommendations are shared in `#auth-ig` threads and on SEP pull requests for SEP authors. Acceptance stays with Maintainers and Core Maintainers.